Mid-shift, a restaurant manager named Chiara remembers that she promised her supplier, Ben, a revised order by Friday. She wants to get it out of her head and onto her list in one sentence.

She can tell Claude, "remind me to send the revised order to Ben by Friday." In the productivity plugin from anthropics/knowledge-work-plugins, the task-management skill covers the phrases "add a task" and "remind me to". It tells Claude to add the item to the Active section of `TASKS.md`, the shared task file, in `- [ ] **Task**` format, and to include context if provided, such as who it's for and the due date. Chiara gave both, so the entry could read:

```markdown
- [ ] **Send revised order** - for Ben, due Friday
```

The context is conditional: the skill asks Claude to include it when the user supplies it.